**Q: How many tools does the Things (AppleScript) extension have, and which ones add or edit items?**

The Things (AppleScript) extension for Claude Desktop provides 21 tools for working with the Things task manager. Four of them carry add or update names, and they form two pairs.

The creation pair is `add_todo` and `add_project`. The update pair is `update_todo` and `update_project`. To-dos and projects therefore each have one tool for adding and one for updating.

Of the remaining 17 tools in the Claude marketplace listing, 13 begin with `get_`, three begin with `search_`, and one is `show_item`.